Wrong domain or ID is the name for a fixable setup problem with MCP tunnels in Claude Enterprise: setup stored a domain or an ID that isn't the right one. The stored value can be corrected in either case. This correction is a separate topic from setup repairs, which deal with running setup again or revoking a certificate authority (CA) that is unused.